The `suppress_notification` flag controls an email in the Claude Enterprise Spend Limits API. Left out, the default applies: Anthropic writes to the member when their spend limit increase request is approved or denied. Passing `suppress_notification: true` stops that message, which fits a setup where your own system reports the result. The flag is accepted on both decision endpoints:

```text
POST /v1/organizations/spend_limit_increase_requests/{id}/approve
POST /v1/organizations/spend_limit_increase_requests/{id}/deny
```